`client.messages.create` in the Claude API Python SDK is called again to hand bash tool output to Claude. The call repeats the tool definition and continues the conversation with the original request, the assistant's `tool_use` block and the matching `tool_result`:

```python
response = client.messages.create(
    model="claude-opus-5-6",
    max_tokens=1024,
    tools=[{"type": "bash_20250124", "name": "bash"}],
    messages=[
        {"role": "user", "content": "List all Python files in the current directory."},
        {
            "role": "assistant",
            "content": [
                {
                    "type": "tool_use",
                    "id": "toolu_01A09q90qw90lq917835lq9",
                    "name": "bash",
                    "input": {"command": "ls *.py"},
                }
            ],
        },
        {
            "role": "user",
            "content": [
                {
                    "type": "tool_result",
                    "tool_use_id": "toolu_01A09q90qw90lq917835lq9",
                    "content": "analysis.py\nprocess_data.py\n",
                }
            ],
        },
    ],
)
```

Keep running commands and returning results for as long as `stop_reason` is `tool_use`.